Behind a restaurant's ordering kiosk sits a job queue that sometimes delivers the same "loyalty program connected" event twice. Each delivery makes the service append the points-lookup tool's full description to the conversation with `claude-opus-5-6`, so the developer started building a table to track which descriptions had already been sent.

That bookkeeping isn't needed to make a repeat safe. With the Messages API's beta for defining tools in a message (header `inline-tools-2026-09-15`), a `tool_addition` block in a `role: "system"` message can carry a tool's definition by value, and repeating an identical definition has no effect. A client may resend it safely, on a retry for instance. The definition has to be identical: a different one under the same name replaces the earlier one from that point on. The beta is available on the Claude API, Claude Platform on AWS, Claude Models on Google Cloud (Anthropic managed) and Microsoft Foundry.